Under the `incident-investigate` skill in Anthropic's claude-tag-oncall plugin, Claude and humans have separate roles in setting severity. Claude may recommend a severity level, or a change to one. Declaring the level is a human's job, and the human in question is whoever the team's section of the oncall memory, the shared notes written by `oncall-init`, says does that.